The record for `claude-opus-4-8` (Claude Opus 4.8) in the Claude Models API lists `max_input_tokens` as 1000000 and `max_tokens` as 128000, the context window and maximum output respectively. Its `capabilities` mark `image_input`, `structured_outputs` and `effort` as supported, with the effort levels `low` and `max` among those flagged. An excerpt of the JSON:

```json
{
  "id": "claude-opus-4-8",
  "max_input_tokens": 1000000,
  "max_tokens": 128000,
  "capabilities": {
    "image_input": {"supported": true},
    "structured_outputs": {"supported": true}
  }
}
```